The lead-finder skill in Anthropic's Small Business plugin tells Claude not to treat a missing connection to Apollo, a data provider, as a blocker when building a prospect list. Its example of a bad response is:

```
"I need Apollo connected to build a prospect list."
```

The skill's reasoning is that most owners in this segment have no data provider connected and never will. If the skill stalls without one, it does not work for the majority of its audience.